**Q:** I want to try both the Modal and Daytona self-hosted sandbox examples in claude-quickstarts. I assume each one needs its own agent and environment created separately?

**A:** No. The five webhook-started providers under `managed-agents/self-hosted-sandboxes/` (`cloudflare-containers/`, `cloudflare-worker/`, `daytona/`, `modal/` and `vercel/`) share one Managed Agents agent and one environment. Both are declared in `webhook-demo/`, and you create them by running this from that directory:

```
ant apply --yes .
```

After that, follow the provider's README, which serves as its own runbook: set up, deploy, register the `session.status_run_started` webhook in the Console, and test. Put the environment key and the webhook secret in the provider's own secret store, never in a file in the repository.